"Option A - Train scANVI from Scratch" is one of two ways to build a scANVI model in the scRNA-seq integration reference of the bio-research plugin's scvi-tools skill. It registers the counts layer, batch key and cell type labels directly with the `SCANVI` class and trains for up to 200 epochs. The recommended choice is the other one, Option B, which initializes scANVI from a trained scVI model.

```python
scvi.model.SCANVI.setup_anndata(
    adata, layer="counts", batch_key="batch", labels_key="cell_type"
)
scanvi_model = scvi.model.SCANVI(adata, n_latent=30, n_layers=2)
scanvi_model.train(max_epochs=200)
```